# Diagnosing vault credential problems in Managed Agents

In Claude Managed Agents (beta), a vault's environment variable credential appears inside the sandbox as a placeholder. The real secret is substituted as requests leave. This credential type is unavailable with self-hosted sandboxes.

## The variable does not contain the key

That is the intended behavior. Substitution happens only in outgoing HTTPS requests to hosts the credential allows, which keeps the secret out of the model's direct reach.

## The service rejects requests after a switch to header-only injection

The recommended `injection_location` is:

```json
{"header": true, "body": false}
```

It suits services that read the key from a header, and you should confirm that before applying it. A service that looks in the body finds the placeholder there and rejects the call. Headers are preferred because bodies are frequently built from content the agent reads, so a key placed in one is more exposed.

## The host is on the credential but cannot be reached

Two lists are involved. The credential's `networking` setting names the hosts that may receive the secret, and it opens none of them. The environment has to allow the host too, which in a `limited` environment means listing it in `allowed_hosts`.

## The real secret showed up in a response

The service sent it back. An endpoint that echoes request headers does this, and the response arrives in the sandbox unredacted. Remove hosts of that kind from the credential.

## A third-party token is readable in the sandbox

Code in the sandbox probably exchanged a stored secret for the token. A token obtained this way is returned without redaction. Fetch the token in your own application and put it in the vault instead.